Custom Compose files and mounted files go unfound by the new stack when a Docker Compose deployment of self-hosted Claude Managed Agents leaves 0.15.0 or earlier without updating the earlier Compose paths. On Kubernetes, the comparable symptom is a failed `helm upgrade`, which you prevent by naming the server's Services in the sandbox values file. That Kubernetes requirement applies to deployments configured with `egress.mode: gateway`.